Late on a Friday, the maker of a recipe-planning app built on the Claude API sees something odd. A configuration he expected to win his automated comparison has collapsed to the bottom. He blocks out next week to work out what the model is doing wrong.

His first suspect should be the eval, meaning the cases, the harness that runs them and the grader that scores them. In practice, the most surprising eval results usually turn out to be bugs in the eval and not facts about the model. An hour of auditing up front routinely saves days of chasing phantom differences. He can start by running a handful of cases end-to-end, then read the eval's code, config and data, and investigate model behavior only if the result survives those checks.